**What `anthropic-user-profile-id` must contain**

`anthropic-user-profile-id` has to hold a well-formed ID belonging to one of your organization's user profiles. In Claude Platform linked billing (beta), a malformed value, or the ID of a profile that isn't your organization's, makes the Claude API return `400 invalid_request_error` without an error code. Replace the value with the customer's user profile ID:

```
anthropic-user-profile-id: <customer's user profile ID>
```